**Scripted phone systems and reasoning voice agents, as compared in an Anthropic and Vapi webinar**

The description of "Voice and Intelligence: Building the Human Interface for Customer Experience", an on-demand webinar with speakers from Anthropic and Vapi, sets two ways of answering a customer call against each other.

*Scripted phone systems.* Their reach ends where the script ends. In the description's words, they "only handle what the script anticipated." The description treats this as a limit that affects the majority of calls, because it holds that most callers are after something the script did not foresee.

*Voice agents that reason.* The description argues that these agents can still deal with a request that falls outside anything a script planned for.

The webinar covers the two parts that come together in this kind of voice AI. One is real-time voice infrastructure. The other is a frontier LLM (large language model), and Claude is the example given. Viewers are told they will learn how the two combine into what the webinar page calls a "genuinely human interface."

The page also names the work that, in its view, Vapi and Claude are uniquely suited for. It gives a range with three named points:

- inbound support
- outbound qualification
- complex multi-step tasks

After the use cases, the last listed topic looks ahead. It asks where voice AI goes next and how a viewer can position a team for that direction.